No token file and no spiffe-helper process are needed when a Go service fetches its own SPIFFE token for the Claude API. The service writes a function of type `func(ctx context.Context) (string, error)` that requests a JWT-SVID (SPIFFE's signed identity token) for the audience `https://api.anthropic.com`, and the Anthropic Go SDK uses it as the token provider for Workload Identity Federation. The library behind it is go-spiffe.

```go
import (
	"github.com/spiffe/go-spiffe/v2/svid/jwtsvid"
	"github.com/spiffe/go-spiffe/v2/workloadapi"
)
// ...
const audience = "https://api.anthropic.com"

source, err := workloadapi.NewJWTSource(ctx)
if err != nil {
	panic(err)
}
defer source.Close()

fetchJWTSVID := func(ctx context.Context) (string, error) {
	svid, err := source.FetchJWTSVID(ctx, jwtsvid.Params{Audience: audience})
	if err != nil {
		return "", err
	}
	return svid.Marshal(), nil
}
```